**A `404` from a correct URL**

The address was checked three times, yet a cURL step in a theater ticketing company's deploy pipeline still gets `404` when it tries to manage Claude in Slack. The command sends only a key and a version.

The Claude Tag API is in beta (Claude Enterprise organizations only), and without its beta header every request returns `404`, as if the endpoint didn't exist. Three headers belong on every cURL request:

```bash
curl "$ENDPOINT_URL" \
  -H "x-api-key: $ANTHROPIC_API_KEY" \
  -H "anthropic-version: 2026-10-21" \
  -H "anthropic-beta: experimental-claude-tag-2026-10-21"
```

Here `ENDPOINT_URL` stands for the endpoint being called, and the key is an Enterprise Admin API key. A request with a JSON body adds a fourth header, `content-type: application/json`. The SDKs and the `ant` CLI send the version and beta headers on their own, but a cURL command must list them.